Opening a plugin she plans to adapt for her nonprofit, a program manager notices a tool name with two odd symbols in front of it. She wonders whether it is a typo or a sign that something needs changing.

It marks a customization point. The MCP workflow of the cowork-plugin-customizer skill, in Anthropic's anthropics/knowledge-work-plugins repository, tells Claude to begin by looking for values prefixed with `~~`, for example `~~Jira`. That is step 1 of finding and connecting MCP servers, the connectors a plugin uses.

Step 2 tells Claude to check the findings of earlier phases of the customization and ask whether it already learned which tool the user uses. The answer decides the route: a known tool leads to a search for that specific tool, and an unknown one leads to a broader keyword search.